**Comparison: three Claude API skills that improve an existing agent**

Anthropic's article "Building agents: When to fold subagents into your main agent loop" (October 22, 2026) describes several Claude API skills. Three of them act on an app that has already been built, and each looks at a different part of it.

| Skill | What it examines | What it produces |
|---|---|---|
| `/claude-api prompt-audit` | Prompts, skills and tool descriptions | Flags on instructions written for older models, with proposed fixes as a diff |
| `/claude-api hillclimb` | An app measured against an existing eval | Iterative improvements to the app, including its system prompt |
| `/claude-api cost-optimize` | Where the app's calls go | Proposed savings, one change at a time |

The audit skill addresses the age of an agent's instructions. Text that was written with an older model in mind may sit in a prompt, a skill or a tool description, and `/claude-api prompt-audit` can flag it in any of the three. Its suggested corrections arrive as a diff, a listing of changes against the current text.

`/claude-api hillclimb` is the one defined in terms of an eval, meaning a set of test tasks used to score the app. It improves the app over repeated rounds against that set, and an agent's system prompt is among the things it can be used on.

Cost and latency are the concern of `/claude-api cost-optimize`. After profiling the calls, it draws its proposals from options such as prompt caching, trimming input and output tokens that are not needed, effort, and model choice. Anthropic says this can help lower cost and latency on a given agent design.